**Q: Isn't plan mode in Claude Code just a suggestion? I assumed Claude could still touch my files while it's "planning."**

That assumption is wrong. While Claude Code is in plan mode, Claude is able to read the codebase, but it cannot edit files until you, the engineer, accept the plan. Claude Academy's AI-native SDLC playbook treats this as a governance control: the mode itself enforces that design review takes place before any code gets generated. If you read the plan and decide the approach is off, there is no code to unwind at that point. Changing course means editing a document, and Claude can start modifying the repository only once you have accepted the plan.